**How to request one compaction inside a Go tool loop**

A tool runner in the Anthropic Go SDK makes many requests from one set of params, so a compaction setting stored there would trigger a new summary on each of them. For that reason the runner refuses it: finding `Compaction` in `Params`, the following `NextStreaming()` or `NextMessage()` call removes the value and returns an error. To get a single compaction after the current turn, pass the `compact-2026-09-04` beta in `Betas` and hand the same config to `runner.CompactBeforeNextTurn()`.

```go
runner.CompactBeforeNextTurn(anthropic.BetaCompactionConfigUnionParam{}) // {"type": "summarize"}
```